**Q: My understanding is that once a Claude Agent SDK agent delegates to a subagent, the subagent takes over the conversation and the main agent is finished. Is that right?**

No, the main agent carries on after the delegation. The sequence has three parts. First the main agent calls the Agent tool, naming the subagent and passing it a prompt. Next the Agent tool executes that subagent in a separate context, where it has its own conversation history and tools. Finally the results return to the main agent, which continues processing.

In the Claude Cookbook's chief of staff example for the Python SDK, the chief of staff agent delegates a hiring question to the `financial-analyst` subagent. The analysis happens in the subagent's context, and the results go back to the chief of staff agent so that it can keep working on the request.